**Q: We'd rather not treat Claude as a public client. Can it use `private_key_jwt` with a Client ID Metadata Document?**

In some cases. When your connector's authorization server metadata lists `private_key_jwt`, Claude can present a second Client ID Metadata Document (CIMD), whose URL ends in `/confidential_client`, and authenticate with a signed client assertion.

How far you can rely on it depends on the kind of sign-in. On Enterprise Managed Auth exchanges, which connect an organization's users without a consent screen, Claude can take this path even when `"none"` isn't listed in `token_endpoint_auth_methods_supported`. On other sign-ins it does so only for some servers. For those, the normal rule holds: Claude selects CIMD when both `"client_id_metadata_document_supported": true` and `"none"` are advertised, and otherwise falls back to Dynamic Client Registration.